# Worked example: finding a Slack channel in Claude Tag and reading its settings

An administrator knows a channel by its Slack identifiers and wants to learn whether it is set up for Claude Tag and which of its settings are its own. The Claude API's beta Slack Channels endpoints answer both questions.

**Listing the workspace.** The administrator starts with List Slack Channels:

```
GET /v1/organizations/claude_tag/slack_channels
```

The response contains the set-up channels of one Slack workspace, with the newest `created_at` first. Channels that are not set up are missing from it, because the complete list of a workspace's channels is held by Slack. If the organization owns the workspace only through a Slack Enterprise Grid, the request returns 404 until it is set up.

**Narrowing to one channel.** Paging through every result is unnecessary here. Adding `slack_channel_id` to the List request looks the channel up by its Slack identifiers, and the endpoint ignores `limit` and `page` in that case. An empty `data` means that the channel is not set up. In this example `data` holds the channel, so the administrator moves on to reading it.

**Reading the settings.** Get Slack Channel takes the channel's identifier in its path:

```
GET /v1/organizations/claude_tag/slack_channels/{id}
```

The response includes `settings` and `sources`. The second field names the settings level that each value comes from, and it does so whether or not the request passes `include_inherited=true`. To decide which values belong to the channel and which are inherited, the administrator reads each value's source rather than checking whether the value is null.